**Worked example: a two-turn exchange with Claude in Rust**

This program uses the beta Claude API Rust SDK (the `anthropic` crate) to ask `claude-opus-5-6` one question:

```rust
use anthropic::Client;
use anthropic::types::messages::{MessageCreateParams, MessageParam};

#[tokio::main]
async fn main() -> anthropic::Result<()> {
    let client = Client::from_env()?;

    let params = MessageCreateParams::new(
        "claude-opus-5-6",
        [MessageParam::user("What is the capital of France?")],
        16000, // max_tokens
    );
    let message = client.messages().create(&params).await?;
    println!("{}", message.text());
    Ok(())
}
```

`MessageCreateParams::new` takes three arguments in order: the model, the messages, and `max_tokens`. The call `message.text()` gives the reply's text for printing.

Optional fields are not part of that constructor. Each one has a setter carrying the field's own name, so a system prompt is added with `params.system("Be brief.")`. Writing the params as a struct literal fails to compile. For types that have several required fields, the SDK supplies `builder()` and `build()`.

A second turn extends the same params with Claude's reply and then the next user message:

```rust
let params = params
    .add_message(message)
    .add_message(MessageParam::user("What river runs through it?"));
```

Inspect the reply before appending it. If it is empty, was refused, or was cut off during a tool call, leave it out of the conversation.

To find out how many tokens the longer conversation holds, convert the existing params into a count request:

```rust
client.messages().count_tokens(MessageCountTokensParams::from(&params))
```

Once the params are ready, send them with `client.messages().create(&params).await?` as in the first turn.